Migrating a sudoku-hint service to a current Claude model, a developer worries most about old thinking settings that might make requests fail. Settings that still return answers seem safe to her.

Legacy thinking configuration goes wrong in two ways, and the quiet one is worse. In a measured migration, a dated budget-tokens shape was rejected outright, at the field level, on every current model; probes verified this. No comparison could run until it was re-authored. The period-correct form that does run everywhere doesn't crash. It inflates cost, and nothing forces anyone to notice. A successful response therefore says little about whether the configuration is sound. She should check the service's thinking parameters against the current API surface during the initial audit, before keeping any cost or quality measurement.